Prompt efficiency, a success criterion for routing support tickets with Claude, is relevant in situations where keeping the token count low is crucial. It looks at performance under minimal context. To measure it, supply varying amounts of context and record routing accuracy for each amount. The goal is at least 90 percent accuracy when the input is just the ticket title plus a brief description.